`auth.claude.com` hosts every OAuth endpoint of Claude Platform OAuth (beta), while `api.anthropic.com` serves the Claude API:

| Endpoint | URL |
| --- | --- |
| Authorization (approval page) | `https://auth.claude.com/oauth/authorize` |
| Pushed authorization request (PAR) | `https://auth.claude.com/v1/oauth/par` |
| Token | `https://auth.claude.com/v1/oauth/token` |
| Revocation | `https://auth.claude.com/v1/oauth/revoke` |
| Claude API | `https://api.anthropic.com` |

Only the approval page's path lacks the `/v1` prefix. Requests for user profiles, and requests that bill a customer, belong on the Claude API host.